Delivering reliably on a smaller commitment beats taking on too much, so whoever leads a planning meeting should push back when the team overcommits. The same person should bring a suggested ordering of priorities instead of starting the team from nothing, make sure each item has both an owner and acceptance criteria that are clear, and call out work that is underscoped or hides complexity. These sprint planning tips belong to the stakeholder-update skill in Anthropic's product-management plugin.